Admin API keys and tokens are the credentials for managing an organization on Claude Platform. They apply to two APIs, the Admin API and the Compliance API. This is a separate case from calling Claude through the Claude API, where a request authenticates with an access token or a Developer API key, and where the method is chosen by where the code runs.